**Prompt-writing practices for PDF support**

PDF support in the Claude API comes with two recommendations about how the request is written. First, place the PDF before the text, so the `document` content block precedes the text block that holds your instructions. Second, when the prompt cites a page, use its logical page number, meaning the number that a PDF viewer displays. Both are best practices for optimal results.